**Rampify questions and answers: requirements, measurement and reporting**

Rampify is a plugin in the Claude marketplace for SEO (search engine optimization) and AI search visibility. The answers below reflect what Rampify states in its listing.

*What must a user have before starting?*
A Rampify account with a site added to it. Starting an account is free.

*What are data credits?*
They are what Rampify charges against for data that it buys, such as keyword volumes. The free starting amount is 200 credits. Paid plans come with a monthly allowance in addition.

*Is Google Search Console required?*
No. Connecting it is optional. A user who does connect it gains indexing status, performance data and optimization suggestions.

*How does Rampify measure results?*
It offers three measures: Search Console performance, conversions by goal, and campaign tracked links.

*Does any measure need something extra on the site?*
Conversions by goal use Rampify's tracking script, so a user who wants that measure should plan for the script.

*Can the findings be shared with people who do not work in the tool?*
Rampify says that Claude can take what Rampify captures and write it up in the company's tone. The listing names three formats: a Slack update, a slide outline and an exec memo.